# Troubleshooting: Claude Code uses the wrong identity, project or model on Claude Models on Google Cloud (Anthropic managed)

These entries apply to Claude Code v2.1.307 or later when it calls the Anthropic-run Claude API through a Google Cloud project.

**The Google account sign-in seems to have no effect.** Look at `GOOGLE_APPLICATION_CREDENTIALS`. That variable is the right tool for a service account: it names the path of a key file in the shell or CI job that runs Claude Code. While it is set, though, Claude Code uses that file and disregards the Application Default Credentials saved by `gcloud auth application-default login`. Unset it, and make sure you signed in with the account that has `roles/claude.user`.

**The provider or workspace isn't picked up.** `CLAUDE_CODE_USE_ANTHROPIC_GOOGLE_CLOUD` must be `1`. `ANTHROPIC_GOOGLE_CLOUD_WORKSPACE_ID` must be present as well, unless `ANTHROPIC_GOOGLE_CLOUD_BASE_URL` is set. Restart Claude Code after changing a variable.

**An unexpected project is in use.** When `ANTHROPIC_GOOGLE_CLOUD_PROJECT` is absent, Claude Code falls back to `GOOGLE_CLOUD_PROJECT`. Set the recommended variable to your project ID.

**The location is `global`.** That is the default for the request URL. The optional `ANTHROPIC_GOOGLE_CLOUD_LOCATION` changes it.

**An update moved the whole team to a newer model.** Pin Claude API model IDs in the `env` block that holds the provider variables, using the IDs you want in place of these examples:

```json
{
  "env": {
    "ANTHROPIC_DEFAULT_OPUS_MODEL": "claude-opus-5-5",
    "ANTHROPIC_DEFAULT_SONNET_MODEL": "claude-sonnet-5-5",
    "ANTHROPIC_DEFAULT_FABLE_MODEL": "claude-fable-5-1",
    "ANTHROPIC_DEFAULT_HAIKU_MODEL": "claude-haiku-4-5-20251001"
  }
}
```